**Q: The same hook handler is in my `~/.claude/settings.json` and in the project's `.claude/settings.json`. Will Claude Code run it twice?**

It runs once. When the same handler is defined in more than one settings file, Claude Code executes it a single time, so overlap between your user settings and the committed project settings causes no double run.

The exception is a copy that comes from a plugin or a skill. Such a copy stays separate from the one in your settings files. If an enabled plugin's `hooks/hooks.json` or a skill's frontmatter defines a handler identical to yours, it isn't merged with your copy, so check those places when a handler seems to fire more often than expected.